Code that walks the Activity Feed (`GET /v1/compliance/activities`) looking for events to check against the beta Access Transparency transparency log should give a missing key and a `null` value one shared branch. The feed omits the key when an event has no leaf in the log, but treating both alike makes a verifier robust. Only `anthropic_access` and `cmek_preserve` events ever have the integer, and other activity types never do. The key to look for is `transparency_log_leaf_index`.